Someone who asks a usage question through an issue on the Claude Cookbooks repository should get a direct answer where one is possible. The drafted reply points to documentation at https://docs.claude.com, cites particular cookbook examples when they apply, and offers Discord (https://anthropic.com/discord) as the place to continue talking. An API bug is sent on to the appropriate reporting channel. Claude takes these instructions from `.claude/commands/review-issue.md`, the review-issue command in anthropics/claude-cookbooks.